**Which Activity Feed types signal a change in organization membership?**

*Building an alert on the Compliance API. Exact names, please, plus a fallback if there is one.*

Four activity types in the Activity Feed surface membership events:

- `org_deletion_requested`
- `org_deleted_via_bulk`
- `org_parent_join_proposal_created`
- `org_join_proposal_decided`

The other method is relisting. Call `GET /v1/compliance/organizations` periodically with a Compliance Access Key that has `read:compliance_org_data`, and see how the set of organizations has changed since the last run. Walk all the pages on every pass: while `has_more` is `true`, send the `next_page` token unchanged as the `page` query parameter. A pass that stops after the first page may miss organizations that the key covers.